A woman who runs marketing for a small chain of bakeries posts short videos on TikTok and YouTube, photos on Instagram and Facebook, hiring notes on LinkedIn and quick updates on X. She wants to look at the numbers for all of these while working with Claude, and she asks whether any single tool covers that whole spread.

Socialinsider does. It is a plugin listed in the Claude marketplace, and it provides social media analytics for six platforms: Instagram, Facebook, TikTok, YouTube, LinkedIn and X. Every network the bakeries use is on that list. The plugin works from her Socialinsider account, pulling live engagement, reach and follower data, which Claude can then use to audit profiles, benchmark competitors and recap campaigns. Its listing is at claude.com/marketplace/plugins/socialinsider.